After an afternoon of test uploads for a home-brewing recipe helper, the developer wants a quick look at what actually landed in Anthropic's storage. The only record so far is a scrollback of printed IDs.

The Claude Files API has a list operation, and in the Python SDK it takes a client and one call:

```python
client = anthropic.Anthropic()
files = client.files.list()
print(files)
```

The result is the first page of uploaded files, ordered newest first, so the afternoon's tests sit at the top. A page holds 20 files by default, which means older uploads may be absent from this output while still being stored. To reach later pages, use the auto-pagination helpers that the Python SDK provides.